A cloud administrator at a publishing house has tasks in Claude Desktop on 3P running against Amazon Bedrock. The web team now wants Code sessions, and he is drafting instructions for each developer to enter a second endpoint and login.

He can drop the draft. `inferenceProvider` and all provider credential keys are always applied to Code sessions, where they select the inference backend and supply credentials. The credential keys are `inferenceGateway*`, `inferenceAnthropicApiKey`, `inferenceAnthropicAws*`, `inferenceAnthropicGoogleCloud*`, `inferenceVertex*`, `inferenceBedrock*`, `inferenceFoundry*` and `inferenceCredentialHelper*`.

A Code session uses the same provider and endpoint as tasks. It also uses the same credentials, with two exceptions: when the organization's launcher starts the session, and when an SSH session uses an AWS or Google sign-in on the host.